**Three people, one short project, no channel**

Hana, Obi and Lukas are drafting a proposal for a company offsite. The work will last a week, and creating a Slack channel for three people feels like clutter. So far Hana has asked Claude alone and pasted the answers to the other two.

They can work with Claude Tag, which is Claude inside Slack, in a group DM. Group DMs are best for shared work among a few people who have no channel for it.

Access there differs from a one-to-one DM. In a group DM, Claude uses the connections that an admin set for the workspace and the organization, and its work is attributed to the agent's own accounts. A one-to-one DM runs on the person's own claude.ai connectors instead. What Claude can reach for the three of them therefore depends on what the admin granted at the workspace and organization level.